A Safety Case that is still open minutes or hours after your team uploaded its findings isn't yet a sign of trouble. In Enterprise Frontier Safeguards, which is in beta, a Safety Case asks you to investigate certain messages, and answers written as files are picked up periodically. The wait to plan for is one day. The location being read on that schedule is the `review-responses/` prefix of your Case bucket, the bucket that holds Safety Case and Transcript files.